Sessions in a genealogy research assistant run for hours. To save money, its developer turns Claude's reasoning off for simple follow-ups and back on for hard ones. Lately long sessions fill up sooner than the visible text suggests, and cached history often goes unused.

Both symptoms trace to thinking, the reasoning that Claude returns in thinking blocks through the Messages API. Thinking counts against the context window: earlier blocks stay in the conversation and count as input, and Claude models differ in which earlier blocks they keep. Some changes also invalidate the prompt cache. Changing the thinking type between requests makes cached messages miss.

She should hold one type, such as `{"type": "adaptive"}`, for the whole session and steer a single hard or routine turn from the prompt. Thinking block clearing frees the space that old blocks occupy.